**A scripted run that stalls on slow tool servers**

Priya runs Claude Code from a nightly script with nobody at the keyboard. One of her MCP servers, the external programs that give Claude extra tools, is slow to connect, and she wants control over how long the first turn holds for it.

Claude Code 2.1.274 (September 17, 2026) added the environment variable `CLAUDE_CODE_MCP_STARTUP_WAIT_MS` for this case. It bounds how long the first non-interactive turn waits for MCP servers that are still connecting. A value of `0` means don't wait:

```bash
export CLAUDE_CODE_MCP_STARTUP_WAIT_MS=0
```

That release also sped up `--input-format stream-json` sessions. Their first turn stopped waiting up to 2s for still-connecting MCP servers whose tools are deferred by tool search. Those tools arrive on a later turn, so Priya should not count on them in the first one.